"Steer the work" is the first of four teaching sections in "Claude Code in action", a Claude Academy course about Claude Code. It holds exactly one lesson, titled "Steering long sessions". That makes it the section with the fewest lessons in the course, since "Configure Claude" has four and the other two sections have two each.